**What pieces make up an eval?**

New to this. What do I have to put together to evaluate Claude on a task?

An eval typically has four parts, as laid out in the Claude Cookbook recipe "Building evals" (March 3, 2024):

1. The **input prompt**, which is fed to the model so that Claude generates a completion from it.
2. The **output**, which results from running that prompt through the model under evaluation.
3. The **golden answer**, which is the reference that the output is compared against.
4. The **score**, which a grading method produces and which represents how the model did on the question.

In the recipe's leg-counting example, a prompt about a snake has the golden answer "0", and the score reflects whether the output matches it.